An observability engineer charts Cowork usage from telemetry, and after an update she sees more responses recorded per task than before. Users also mention that Claude now writes to them in the middle of a task.

Both observations fit one change. In third-party (3P) deployments, Claude Desktop v18.19841.1 (2026-12-01) let Claude send the user messages during a Cowork task where the `otlpContentCapture` setting lists `assistantResponses`, `userPrompts` or `toolDetails`. A collector that captures Claude's responses gets each such message as a response. With `toolDetails` alone, only the message's length is recorded.

She can check which values her `otlpContentCapture` lists and adjust her charts, since responses can include these mid-task messages.